The Claude Code workspace holds Claude Code's API keys, usage and rate limits apart from a Claude Platform organization's other workloads. Nobody in the organization creates it. Anthropic sets it up automatically the first time a member signs in to Claude Code with a Claude Console account. Keys there are tied to individuals: each is bound to the member who created it and stops working when that member is removed.